**Is the failing request's ID enough for a support ticket?**

*My retry with a credit token gets rejected and I've run out of ideas. I was going to paste the retry's request ID and nothing else.*

Send two IDs. Fallback credit on Claude Platform (beta, header `fallback-credit-2026-07-01`) involves a pair of calls: the request that was refused and returned the token, and the retry on another model that tried to redeem it. Give support the request ID of the refusal along with the request ID of the retry.

Before you write in, compare both bodies and both `anthropic-beta` headers. You can also send the token with `mode: "best_effort"` in a test and read `reason`, though that test request is billed.